# Troubleshooting: moving data into and out of the code execution container

These entries concern the code execution tool of the Anthropic API. It is a server-based tool, which means the developer writes no implementation for it. Adding its predefined schema to a request allows Claude, at its option, to run Python inside an isolated Docker container.

**Symptom: code that fetches data from a web address or an external API does not work.**
The container has no network access, so code running there cannot make external API calls. Data has to arrive another way, and the primary way is the Files API, which stores uploaded files and identifies each by a file ID. Upload the dataset first rather than asking Claude to fetch it.

**Symptom: the file was uploaded, but Claude's code has nothing to work on.**
Check the user message. An uploaded file is passed to the tool through a container upload block that carries its file ID, placed beside the text block with the request. In Python the message content looks like this, where `file_metadata` is the object returned by the upload:

```python
[
    {"type": "text", "text": "Run a detailed analysis to determine major drivers of churn..."},
    {"type": "container_upload", "file_id": file_metadata.id},
]
```

**Symptom: Claude says it created a plot or report, but the application does not have the file.**
Generated files are stored in the container and have to be downloaded with the Files API. Search the response for blocks with `type: "bash_code_execution_output"`, because those contain the file IDs of generated content. The Claude Academy course Building with the Claude API then passes the ID to its Python helper:

```python
download_file("file_id_from_response")
```